# Planning worksheet: a build-script agent on Claude Managed Agents

A team wants an agent that writes small Python utilities and installs public libraries to test them. This worksheet records three decisions for Claude Managed Agents (beta, header `managed-agents-2026-04-01`), with code for the Anthropic Python SDK.

**1. Where do the tools run?** The environment settles this, because it defines the agent's sandbox. The options are an Anthropic-managed cloud environment or a self-hosted sandbox on the team's own infrastructure. The team picks `"type": "cloud"`.

**2. What must code in the sandbox reach?** It needs public package registries and code hosts. `limited` networking with `allow_package_managers` set to `True` provides that access.

**3. Which tools does the agent get?** The `agent_toolset_20260401` type switches on the prebuilt tools, among them bash, file operations and web search. An agent should hold only what it needs, and this job does not use the web, so `configs` disables web search and web fetch.

```python
from anthropic import Anthropic

client = Anthropic()

environment = client.beta.environments.create(
    name="build-scripts",
    config={
        "type": "cloud",
        "networking": {"type": "limited", "allow_package_managers": True},
    },
)

agent = client.beta.agents.create(
    name="Utility Builder",
    model="claude-opus-5-6",
    system="You write and test small Python utilities.",
    tools=[
        {
            "type": "agent_toolset_20260401",
            "configs": [
                {"name": "web_search", "enabled": False},
                {"name": "web_fetch", "enabled": False},
            ],
        },
    ],
)
```

**Consistency check.** Decisions 2 and 3 agree with each other. This environment lists no allowed hosts, so web search and web fetch would return nothing in it even if they were enabled. Should the job later require them, the team must both enable the tools and add the needed hosts to the environment's `allowed_hosts` list.